**Pausing tools for a status summary**

Midway through an agent run on the Claude API, the application asks for a written progress report and wants no tool calls on that request. Emptying `tools` would achieve it at a cost: on models with preserved thinking, such as Claude Haiku 5.5, removing a non-deferred tool there invalidates the conversation's existing thinking. The safe method leaves the tool definitions as they were and adds one setting to that request alone, `tool_choice: {"type": "none"}`.